After switching on a discount for repeated input, the builder of a strength-training coach checks the outgoing traffic and is puzzled: each request still contains the athlete's full workout discussion. He wonders whether anything changed.

Prompt caching on the Claude API changes the billing and the speed, not what is sent. The prefix, which is the part of the conversation repeated from earlier turns, is charged at the cache-read rate instead of the input price. That rate depends on the model and is a tenth of the input price or less. The cached part also processes faster.

Writing to the cache costs 1.25x the input price at the default 5-minute duration, and each turn pays that rate only for what is new, such as the athlete's latest message. A cache miss is the exception: it bills the whole prefix at the write price.